**Terraform isn't an option for us. What's the algorithm for making Slack channels match a Claude Tag config in our repo?**

Use the Claude Tag API, which is in beta for Claude Enterprise organizations only, and run three steps:

1. Key the configuration by Slack's own IDs, find each channel by them, and set up any channel that is missing.
2. Compare the values that each returned channel stores with your configuration.
3. Send the settings that differ, and clear the ones your configuration doesn't declare.

Step 3 has two exceptions. The reply mode can't be cleared, so omit it unless it's declared. If the environment is refused with `runner_pool_restricted`, resend the other settings and tell an organization owner. A sync can end Claude's running sessions or let Claude answer where it didn't before.